A tutor once received a flawless solution to a contest problem, then realized it answered a different question from the one on the paper. She wants a solver that guards against misreading. The math-olympiad skill, from Anthropic's claude-plugins-official repository, runs a specification-gaming check first for this reason.

The check looks for a solution aimed at the wrong reading of the problem statement. Before solving begins, the skill explicitly asks "is this the intended interpretation?" It places the check first because it calls solving the wrong reading the #1 failure mode in prior work, where 50 of 63 "correct" answers solved the wrong reading. The skill also applies the check when a user asks "Is this proof correct?", pairing it with adversarial verification of the submitted proof.